**Python, Claude async tools, hand-written Messages API loop. Is there a known-good shutdown pattern?**

Yes: `try`/`finally`, so cleanup runs however `run_loop()` exits.

```python
def end_running_calls() -> None:
    unsent = take_finished(0)
    stopped_text = (
        "This tool call was stopped before it finished. Its outcome is unknown."
    )
    for tool_use_id in running:
        unsent.append(
            {
                "type": "tool_result",
                "tool_use_id": tool_use_id,
                "content": f"{packages[tool_use_id]}: {stopped_text}",
                "status": "failed",
            }
        )
    running.clear()
    packages.clear()
    stop.set()
    executor.shutdown(wait=False, cancel_futures=True)
    if unsent:
        add_results(unsent)


try:
    run_loop()
finally:
    end_running_calls()
```

These names belong to your program, not the SDK. `take_finished(0)` gathers finished but unsent results without waiting. `running` and `packages` track live calls and their package names. `stop.set()` and `executor.shutdown(...)` halt the background work. `add_results` stores the results in `messages`. The function makes no API request.